**Keeping a local Claude Code agent from reading too much**

By default, a local Claude Code agent can access anything on the computer that the developer can. To confine file-tool reads to the project and block a list of paths in a way developers cannot undo, Anthropic's November 23, 2026 enterprise security guide names `permissions.blockReadsOutsideWorkingDirectories` and `sandbox.filesystem.denyRead` as the locked configuration. An organization that wants only a starting point for developers to add to can write Read deny rules covering its sensitive paths. Those rules go in `permissions.deny` within managed settings.